To assess a company's liquidity, the current ratio, quick ratio and cash ratio can be computed from its financial statement data. For profitability, the measures are gross margin, operating margin, net margin, return on equity (ROE) and return on assets (ROA). These eight ratios form the liquidity and profitability categories of analyzing-financial-statements, the custom financial ratio skill for Claude found in Anthropic's claude-cookbooks GitHub repository.